Provider guides exist for eight identity providers in Workload Identity Federation, the Claude API feature that accepts short-lived OIDC tokens in place of static keys: AWS, GitHub Actions, Google Cloud, Idira Secure Workload Access, Kubernetes, Microsoft Entra ID, Okta and SPIFFE. Every guide explains three things for its platform: where the workload's JWT comes from, what the claims in that JWT look like, and which federation issuer and federation rule configuration to register.